A podcast producer's assistant app answers questions about episode transcripts, which are stored as plain text. Its developer copied display code from an earlier PDF project, and that code looks for page numbers to show where a quote came from. Transcripts have no pages, so she wonders how Claude can locate anything in them.

Citations in the Claude API handle the two source types differently. For PDFs, a citation gives `start_page_number` and `end_page_number`. For plain text sources, sent with source type `text` and media type `text/plain` and `"citations": {"enabled": True}` (Python), a citation gives character positions instead, pinpointing exactly where in the text Claude found each piece of information. Her code should read those character positions rather than page numbers, and it can use them to highlight the matching stretch of the transcript.